**Q: I set `inferenceFoundryBaseUrl` to our gateway, so the Claude add-in for Microsoft 365 goes through it too, doesn't it?**

It doesn't. `inferenceFoundryBaseUrl` is the Claude Desktop on 3P key that sends Microsoft Foundry traffic through a gateway you operate, and it changes the endpoint for the Claude and Code tabs. The Claude add-in for Microsoft 365 does not apply the key yet and keeps calling the Microsoft Foundry resource endpoint directly. If the add-in must also go through your gateway, set that up separately by following "Route Foundry direct through your own gateway" in the add-in's setup guide.